**`.claude/skills/`: single-project install of `create-mcp-app`**

The `.claude/skills/` folder inside a project directory installs a Claude Code skill for that project only. To add the `create-mcp-app` skill there, which teaches Claude Code to scaffold MCP Apps (interactive UI applications for the Model Context Protocol), clone the ext-apps repository and then copy the skill. On macOS or Linux, this command creates the folder and copies the skill into it:

```bash
mkdir -p .claude/skills && cp -r ext-apps/plugins/mcp-apps/skills/create-mcp-app .claude/skills/create-mcp-app
```